The Cloudglue plugin, a video analysis plugin made by Aviary Inc., carries the "Verified" developer tier in the Claude marketplace. According to the marketplace listing, Verified plugins come from developers whose identity Anthropic has verified, so the tier shown on Cloudglue's page refers to that identity check on its developer.